**Q: The private key for my new MCP tunnel server cert is passphrase-protected. I assume Claude Enterprise is fine with that as long as it pairs with the cert?**

No, a passphrase prompt fails the check. With OpenSSL 3, in the directory that holds `tls.crt` and `tls.key`, the key comparison is:

```bash
[ "$(openssl x509 -in tls.crt -noout -pubkey)" = "$(openssl pkey -in tls.key -pubout)" ] && echo "key matches"
```

It passes only when `key matches` prints with no passphrase prompt. This is one of three required results for a certificate that you issue, alongside trust and hostnames. If any result is missing, compare both certificates (the CA certificate and the server certificate) with the certificate requirements, and issue a server certificate that passes.